**A Safety Case that closed on day 8**

*Q: Our records show a Safety Case flipping to `closed` on day 8. I always understood that Anthropic has to process the response inside the 7 days. Were we late?*

Not if you wrote a valid response file by day 7. In Enterprise Frontier Safeguards (beta), your team has 7 calendar days to respond to a Safety Case, which is Anthropic's request to investigate a set of messages. A valid file written to `review-responses/` in your Case bucket within those days counts, even when Anthropic's scheduled check reads it after they end. A file written on day 7 and read on day 8 is on time. The condition is validity: Anthropic doesn't tell you when a file is invalid, so check a last-day file against the rules before writing it.